An error code from the Claude platform's beta Environments API shows up twice: once on the error and again inside a nested object whose type differs for each error. Invalid metadata, for instance, uses `BetaInvalidMetadataErrorDetails`, while an archived environment uses `BetaEnvironmentArchivedErrorDetails`. That nested object sits in the field named `details`.

```
error_code: "invalid_metadata"
details: BetaInvalidMetadataErrorDetails
  error_code: "invalid_metadata"
```